**Q: A model I want is missing from the `/model` list, and Claude Code warns it's restricted every time I start. How do I fix both?**

The missing entry is expected: Claude Code's `/model` picker hides models your organization restricts. To get access, ask your organization admin to enable the model.

The notice recurs because your configuration still names the restricted model. Find the value and remove or update it in whichever of these places it's set:

- the `--model` flag
- the `ANTHROPIC_MODEL` environment variable
- the `model` field of a settings file
- the `model` frontmatter of a subagent, skill, or command

In the meantime, run `/model` and choose from the models your organization allows.